Installing releases, keeping a database running, and securing servers and tool sandboxes are all your jobs once the Claude Managed Agents service lives in your cloud account or on-premise data center. The unit you look after may have a single server or several, which together with their database and your sandboxes make up what self-hosted Claude Managed Agents calls a deployment.